A project that begins on the Claude API and later needs a cloud platform may ask where Agent Skills keep the same coverage. Skills are packaged instructions and resources that Claude uses when relevant, and on the Claude API they work with every model through both Managed Agents and the Messages API. Two cloud platforms offer that identical availability: Claude Models on Google Cloud (Anthropic managed) and Claude Platform on AWS.